# Worked example: a Max subscriber leaves from an Android phone

Marta pays for Claude's Max plan and mostly uses Claude for Android, which she installed from Google Play, where it appears as Claude by Anthropic. (The iOS app has the same listing name on the App Store.) She wants to delete her account but keep a copy of her data.

Her first move is to switch devices. Exporting Claude data is done on web or desktop, so she runs the export from her laptop. She does this before anything else because deletion is permanent and would cut off her access to the saved data.

Next she deals with the subscription. On a Pro or Max plan, the subscription is canceled from Billing settings before the account is deleted. Marta cancels, and since her current subscription period still has some time to run, she waits for it to end.

After the subscription lapses, she picks up her phone and works through the deletion in Claude for Android:

1. She opens the Claude app and taps the menu button in the upper left corner.
2. She taps her initials in the lower left corner.
3. She taps "Profile."
4. Under Account Actions, she taps "Delete Account."
5. She taps "I Understand" to confirm.

The account is now permanently deleted. The export on her laptop is what she keeps.